**Does hosting the sandbox yourself mean nothing is retained?**

Running the sandbox on your own hosts doesn't by itself bring zero data retention (ZDR). A Claude Managed Agents session is a stateful resource whose transcript stays until you remove it, and ZDR eligibility is absent unless you use self-hosted Managed Agents under Legacy ZDR. These terms apply to memory stores in self-hosted sandboxes, which the Claude API offers in beta under the header `managed-agents-2026-04-01`.